**How do I check that my MCP App's entry point works in Claude?**

*New to this. I marked a tool on my remote connector as a global entry point so the app shows up without a prompt. Where do I look to see if it worked?*

Testing takes two steps. First, refresh the connector's tools list: select the connector at claude.ai/customize/connectors/yours, open the three-dot menu and click **Refresh tools list**. Then open the Artifacts page (claude.ai/artifacts) in Claude on the web.

A listed app shows up either as its own tile or in the page's **New** menu, so look in both places. Claude displays no error when it leaves an app out, so if yours is absent, check the tool's `_meta`, the connector type and the account's access.